Four kinds of content should be kept out of a CLAUDE.md file, the project memory written for future Claude sessions. Verbose explanations are excluded, as are records of one-off fixes. So are generic best practices and information that is already obvious from the code. These exclusions are set out in update-guidelines.md, the reference file for the claude-md-improver skill in the CLAUDE.md Management plugin of Anthropic's claude-plugins-official repository.